Replacing a working key is the wrong reflex for one kind of bare 404 `Not found` from Anthropic's Compliance API. The credential can be valid and the response can still be this `not_found_error`, if no log exists that the key is able to read. So the bare message does not necessarily indicate an authentication problem when the request went to the transparency log endpoints.